**Q: I'm on Claude Max with usage credits turned on. If a third-party tool works with my subscription, that activity comes out of my normal plan limits at no extra cost, right?**

Don't count on it. Anthropic may, at its discretion, allow paid subscribers who have enabled usage credits to use certain third-party tools to access services included in paid subscription plans. That permission covers certain tools only and is not guaranteed. Anthropic also reserves the right to draw such use from your usage credits rather than your subscription limits, and you are responsible for any usage credit charges incurred this way. The preferred approach for third-party tools is API key authentication through Claude Console or a supported cloud provider, or linked billing in apps that offer it.